**Per-user spend limits in the Claude Enterprise seat migration**

A per-user spend limit caps one individual's spending in Claude Enterprise, and it stays in place after the migration to Claude Enterprise seats. What it counts changes. On Standard and Premium seats it counts only usage credits, called "extra usage" in settings. On usage-based seats it counts all of the user's usage. A user with a $0 limit is blocked right after migration, and one with a very low limit, such as $1, can be blocked soon after.